**Many agents needing first tokens at the same moment**

Launching a large number of different agents together can make some MCP calls fail briefly in Claude Managed Agents. Every agent needs its own access token per `wag` credential, and getting one involves Anthropic signing a grant. Signing is limited per organization, per minute. Past that limit, the calls affected are those requiring a new access token, and the failures last until the following minute. The limit is part of the workload authorization grants beta.